**Q: What is the plugin-settings skill in Anthropic's plugin-dev toolkit for?**

The plugin-settings skill teaches one convention for giving a Claude Code plugin its own configuration. It documents the `.claude/plugin-name.local.md` pattern, in which the configuration is kept in a file that combines YAML frontmatter with markdown content. The skill is at version 0.1.0 and is one of the seven skills in plugin-dev, a toolkit for developing Claude Code plugins in Anthropic's GitHub repository anthropics/claude-plugins-official. Its file is `plugins/plugin-dev/skills/plugin-settings/SKILL.md`. The other six skills in the toolkit are hook-development, mcp-integration, plugin-structure, command-development, agent-development and skill-development.